**`system.message` in Claude Managed Agents**

`system.message` is the Claude Managed Agents event that appends system-level guidance in the middle of a session. It adds 1–1000 text items to the session's system context, while the agent's `system` field stays fixed for the session. When the session is waiting on `requires_action`, the event is accepted only trailing a tool result in the same request. It works only on models that support mid-conversation system messages. According to the docs as of the launch-your-agent inventory's 2026-09-21 refresh, those were Claude Fable 5.1, Mythos 5.1, Fable 5, Mythos 5, Opus 5.5, Opus 5 and Opus 4.8. Other primary models reject it.